`mcp-client-2025-04-04` identifies the previous version of the MCP connector, and that version is deprecated. The connector, which lets Claude's Messages API reach remote Model Context Protocol (MCP) servers without a separate client, has beta status. The beta header listed for the feature is `mcp-client-2026-11-21`, a different value from the deprecated one.